Handing the model a PNG as a tool's output means returning an array that contains a block of `type: "image"`. The block's `source` has three fields: `type: "base64"`, the encoded `data`, and `media_type: "image/png"`. In the Anthropic TypeScript SDK, such an array can come from an async `run` function, which awaits the capture first. The function below (with `takeScreenshot` written by the application) belongs to a `take_screenshot` tool with `inputSchema: z.object({ url: z.string() })`, defined through the beta helper `betaZodTool`.

```typescript
run: async (input) => {
  const result = await takeScreenshot(input.url);
  return [
    {
      type: "image",
      source: { type: "base64", data: result.screenshot, media_type: "image/png" }
    }
  ];
}
```